Every employee at Mei's translation agency gets the Claude add-ins from one custom manifest, backed by Amazon Bedrock. She wants to add a trace destination and its bearer token there, and her first draft puts both after the `?` in the URL.

For direct-provider deployments of Claude for M365 (the Claude add-ins for Excel, PowerPoint, Word, and Outlook on Bedrock, Vertex AI, Foundry, or a gateway), the manifest's taskpane URL is a valid place to configure a custom OpenTelemetry collector. Mei appends the keys to that URL, but `otlp_headers` goes after `#`, which keeps the credential out of server request logs:

```text
https://pivot.claude.ai/?otlp_endpoint=https://otel-collector.example.com#otlp_headers=Authorization=Bearer%20<token>
```

The space after `Bearer` is written as `%20`. If a bootstrap endpoint response also sets one of these keys, its value overrides the manifest parameter.